**Q: I manage Merchant Center accounts for clients, and when I take over a new one I want an overall picture before I touch individual items. Can the Google Merchant Center by Markifact plugin in Claude look at the entire account in one go?**

Yes, that is the job of the plugin's `google-merchant-center-audit` skill. It runs a Google Merchant Center audit through Markifact and is used to review a whole account at once. The areas it covers include disapprovals, product data quality and prices against benchmarks. For narrower follow-up work, the same plugin has separate skills: `google-merchant-center-disapprovals` finds and fixes disapprovals, and `google-merchant-center-products` adds, updates and removes products.